**Q: Hi! If my fallback credit can't be redeemed, I'd rather pay full price than have the retry fail for my user. Is there a setting?**

Set `mode` to `best_effort` in the object form of `fallback_credit_token`, which needs the header `anthropic-beta: fallback-credit-2026-07-01` on the beta Claude Messages API.

```json
{"fallback_credit_token": {"token": "<token from stop_details>", "mode": "best_effort"}}
```

With the default, `strict`, a failing redemption is a 400 and the retry isn't served. With `best_effort`, the retry is served either way: after a token-layer failure it proceeds at normal price, and the response reports the outcome in `usage.fallback_credit`. Two failures stay hard in both modes: a malformed token, and combining `fallback_credit_token` with `fallbacks`.